**Q: I've already made an agent and an environment for Claude Managed Agents. What does starting a session look like in Java, and how do I get its ID?**

Build a `SessionCreateParams`, from `com.anthropic.models.beta.sessions`, and pass it to `client.beta().sessions().create(...)`:

```java
import com.anthropic.models.beta.sessions.BetaManagedAgentsAgentParams;
import com.anthropic.models.beta.sessions.BetaManagedAgentsSessionAsyncToolsEnabledParams;
import com.anthropic.models.beta.sessions.SessionCreateParams;

var session = client.beta().sessions().create(SessionCreateParams.builder()
    .agent(BetaManagedAgentsAgentParams.builder()
        .id(agent.id())
        .version(agent.version())
        .build())
    .environmentId(environment.id())
    .asyncTools(BetaManagedAgentsSessionAsyncToolsEnabledParams.builder().build())
    .title("Quickstart session")
    .build());
System.out.println("Session ID: " + session.id());
```

`.agent(...)` identifies the existing agent, `.environmentId(...)` takes your environment's ID, `.asyncTools(...)` enables async tools, and `.title(...)` labels the session. The create call returns the session object, and `session.id()` reads its ID. You use that ID afterward to send events with `client.beta().sessions().events().send(...)`.